Windows users of Claude Desktop for Claude for Government do not get Advanced file analysis in Chat or Cowork (the app's agentic workspace) from a legacy `.exe` install, because both features depend on how the app was installed. They are offered only on an installation made from the `.msix` package. An administrator who is replacing the older `.exe` install therefore deploys the `.msix`, choosing a current version of it.